A platform engineer named Tomás has two identifiers pasted into a ticket, `apc_01SvpyRQK3nN6eH9uhRA7n1q` and `capp_011CZkZjLP1cWxj5EtMmdgbq`, and can't remember which goes where in the URL for looking up a stored service login in Claude Tag.

The prefixes settle it. The beta Get Bundle Credential endpoint of the Claude API takes two path parameters, both strings. `bundle_id` identifies the Bundle and starts with `capp_`. `credential_id` identifies the credential, a secret the Bundle holds for an outside service, and starts with `apc_`. The Bundle comes first in the path, so Tomás builds:

```
GET /v1/organizations/claude_tag/bundles/capp_011CZkZjLP1cWxj5EtMmdgbq/credentials/apc_01SvpyRQK3nN6eH9uhRA7n1q
```